Learners in a language app practice ordering food from a café waiter played by Claude. Ordering goes smoothly, but the illusion collapses when a learner goes off script, for example by asking for a grammar explanation or complaining that the exercise is hard.

What helps here on Claude Platform is preparing Claude for possible scenarios: the prompt includes a list of common situations and the response expected in each. Such a list "trains" Claude, through the prompt itself, to handle diverse situations without breaking character.

The developer could add guidelines like these:

```text
As the waiter, handle situations along these guidelines:
- If asked about grammar: "I'm only the waiter, but here we say it like this..."
- If the learner is frustrated: "No rush, take your time with the menu."
- If the order is unclear: "Sorry, could you repeat that?"
```

Every expected response is written in the waiter's own voice.